**Reading a refusal that names an encrypted field**

A market researcher building a competitor report in Claude Code collects error text from teammates and wants to sort out what each message refers to:

```text
API Error: 400 ... Invalid `encrypted_content` in `search_result` block
API Error: 400 ... Invalid `encrypted_index` in `text` block
API Error: 400 ... Failed to decrypt web search result content
API Error: 400 ... Invalid `encrypted_stdout` in `encrypted_code_execution_result` block
```

The first three are web search wordings. Each means the Claude API refused the request because the conversation history holds content from the API's hosted web search that it can't decrypt.

The fourth names a different field. `encrypted_stdout` is the output of a hosted code execution program that read such search results, and the API encrypts that output as well. The split matters for recovery: from v2.1.282, Claude Code retries the three web search wordings automatically, while the `encrypted_stdout` message still reaches the user.